VeriActa is a plugin listed in the Claude marketplace, at claude.com/marketplace/plugins/veriacta. Its listing describes it in one line: "Official EU and national law for AI assistants: cited provisions as in force on any date." In other words, the plugin supplies an AI assistant with official legal text from the European Union and from national legal systems, gives each provision with a citation, and presents it in the version that was in force on a given date.